Six tools make up the set Claude receives for working in a Modal workspace: `modal_docs_fetch`, `modal_docs_list` and `modal_docs_search`, then `modal_environment_info`, and finally `modal_exec_bash` and `modal_exec_python`. Every one of the six names starts with the prefix `modal_`. These are the tools that the Claude marketplace on claude.com lists for the Modal connector, which gives Claude direct access to the workspace a user authorizes.